An AWS Region, a Google Cloud project ID or an Azure key vault URL tells a self-hosted Claude Managed Agents server where its secrets are held, and the cloud secret manager in `secret_store.type` determines which one is required. With `gcp_secret_manager`, the project ID goes in `secret_store.project` (`CMA_SECRET_STORE__PROJECT`). With `aws_secrets_manager`, the Region goes in `secret_store.region` (`CMA_SECRET_STORE__REGION`). With `azure_key_vault`, a URL like `https://my-vault.vault.azure.net` goes in `secret_store.vault_url` (`CMA_SECRET_STORE__VAULT_URL`). Each setting belongs to its own manager only.